**Small team of three agents here. Should I switch dynamic workflows off to keep my Claude Managed Agents setup simple?**

Leave them on. On the `multiagent_20261001` type (beta), dynamic workflows are enabled by default and belong on every team. A workflow run handles work with many pieces better than a roster does: reviewing hundreds of documents, cross-checking many sources, or repeating one step across many items. Write the setting explicitly, shown here in Python:

```python
"workflows": {"type": "enabled", "predefined_agents": [reviewer.id],
              "inline_agents": {"type": "disabled"}}
```

Here `reviewer` is an agent you created earlier. Add a `system` prompt line saying which tasks start a run, and give the session a budget. The exceptions are when the user has ruled out workflows or asked to keep the agent's cost down; `{"type": "disabled"}` turns them off.